**Q: We connect the Claude Office add-ins through a third-party platform. Word and Excel are fine, so Outlook should take the same models, right? Messages keep failing there and I don't see a model menu.**

That assumption doesn't hold. On a third-party platform, Claude for Outlook supports fewer models than the Claude add-ins for Excel, PowerPoint, and Word. A model that works in one of those apps is therefore not guaranteed to be supported in Outlook.

Model support is the thing to look at when Outlook messages fail or the model menu is missing on this kind of connection. Claude for Outlook itself is generally available through a third-party platform, where it can be used without a Claude account.